Stable is the default release channel of Claude Desktop, and it kept that role when Anthropic introduced a second channel, Latest, on November 17, 2026. Release channels are the streams of builds that the app updates from. Because Stable stays the default, a user receives the more frequent Latest builds only after opting in to them.